Belonging to a project can make a Claude Code cloud scheduled task run visible to compliance reviewers in a Claude Enterprise organization. If the run is part of a project in the new projects experience, the Compliance API can return it, although most runs of such tasks are not returned. The listing with this exception is the remote session list, which covers sessions in the cloud.